**Our Managed Agents job runs overnight from cron with no human around. When a tool call stops for approval, can the script just say yes to everything so the run keeps moving?**

No. Have the script answer `deny`. In Claude Managed Agents (beta `managed-agents-2026-04-01`), the `auto` permission policy lets a tool call pause until someone approves it. You get that behavior when the agent toolset has this setting:

```json
"default_config": { "permission_policy": { "type": "auto" } }
```

For a run that nobody is watching, such as your overnight job, the correct reply to a paused call is `deny`. Replying `allow` to every paused call is the specific pitfall to avoid, so the loop you describe should not go into the cron script.